**Q: I've always pulled Claude's answer from `response.content[0]` in Python. Isn't the first item the text?**

Not always. A Claude API response holds a list of content blocks, and that list can start with a thinking block, so position 0 may not be the text you want. Select the block by its type instead of its position. The Claude Cookbook's PDF notebook, which uses the Anthropic Python SDK, does this:

```python
MODEL_NAME = "claude-sonnet-5-5"

def get_completion(client, messages):
    response = client.messages.create(model=MODEL_NAME, max_tokens=4096, messages=messages)
    return next(block.text for block in response.content if block.type == "text")
```

The `next(...)` expression walks through `response.content` and returns the `text` of the first block whose `type` is `"text"`, skipping a thinking block that comes before it.